**I figured the Claude Code base action just had some unit tests and nothing more. Is that all the coverage there is?**

There is more than that. The test structure of the Claude Code base action in anthropics/claude-code-action has three parts. Unit tests cover the configuration logic. Integration tests cover prompt preparation, the name that the base action's CLAUDE.md gives to the `src/index.ts` component, which runs Claude Code with specified arguments. Full workflow tests are the third part, and they are found in `.github/workflows/test-base-action.yml`. So the unit tests are only one layer, alongside the integration tests and the full workflow tests.